Treating every quiet moment as "finished" gave a hiking-trail app incomplete route descriptions, so the developer switched to exiting only on a normal end of turn. Now some jobs wait forever.

The app runs a Claude Managed Agents (beta) agent with dynamic workflows. When one of its workflow runs ends, the agent must read an ending notice from the server before the work is complete. A `session.status_idle` whose stop reason is `requires_action`, `budget_reached` or `retries_exhausted` says nothing about whether that has happened. The basic loop therefore exits only at `end_turn` with no run open and keeps waiting at every other idle:

```python
match event.type:
    case "session.status_idle":
        if not open_runs and event.stop_reason.type == "end_turn":
            break
        # Any other idle: still waiting. Handle budget_reached and retries_exhausted here.
```

In this Python fragment, `open_runs` is the set of open run IDs. The comment marks code that the developer has to write, since the loop itself does nothing about those two idles.